**Is a particular bundler required for an MCP App?**

No specific bundler is mandatory for an MCP App, an interactive UI delivered through the Model Context Protocol. Serving the UI files unbundled is possible, and so is using whichever bundler a team prefers, as long as the developer configures the Content Security Policy (CSP). For developers who want the UI and assets packed into one HTML file for convenience, the manual setup route uses Vite together with `vite-plugin-singlefile`.